**Q: My CI job logs in to the MCP Registry with a GitHub PAT and the login looks fine, but it won't let me publish under our organization. Is the token missing something?**

Quite possibly. A Personal Access Token (PAT) used with `mcp-publisher` must let the official MCP Registry read your organization role. A token that can't do so still publishes to your personal namespace, and organization publishing is silently unavailable, which matches what you see.

The requirement depends on the token type:

- A classic PAT needs the `read:org` scope.
- A fine-grained PAT needs Organization permissions → Members → Read-only, the fine-grained equivalent of `read:org`. Without it, GitHub returns no organization membership for the token.

The account must also be an Owner of the organization to publish under `io.github.<orgname>/*`. The registry is currently in preview.